An accountant named Ruth wants an agent to reconcile ledgers on the last day of each month. Her IT contractor has a schedule string from an older job runner, with six fields and a letter in it, and asks whether it will carry over.

It won't. The Anthropic Terraform provider's `anthropic_beta_deployments` data source describes the cron `expression` of a Claude Managed Agents deployment schedule (`items.schedule.cron.expression`) as a 5-field POSIX cron expression. Extended cron syntax is not supported. That rules out seconds or year fields and the special characters L, W, # and ?. Predefined shortcuts such as @daily are not supported either.

The contractor has to express the timing in five fields: minute, hour, day-of-month, month and day-of-week, in the style of "0 9 * * 1-5" for weekdays at 9am. The sixth field and the letter both have to go.